By default, members of a Claude Team or Enterprise organization have to approve write-capable connector tools task by task in Claude Cowork and can't skip that step. Letting them bypass the per-task approval requires changing an organization setting that starts out off. It's in **Organization settings > Cowork**, under **Permissions**, and its name is **Allow "Always allow" for connector tools**.